# Troubleshooting List RBAC Groups in the Claude API

This entry covers `GET /v1/organizations/rbac_groups`, the beta organization endpoint that returns the RBAC Groups of a Claude Enterprise tenant.

**Can my organization use this endpoint?** Confirm the organization type before debugging anything else. Only Claude Enterprise organizations have access to the RBAC Groups API, so an organization of another kind is outside its scope regardless of how the request is written.

**Only 20 groups come back, though the tenant has more.** Twenty is the default page size. The optional `limit` query parameter sets how many items a page contains, and `20` applies when it is omitted. Raise it or fetch the remaining pages.

**Which value can `limit` take?** The minimum is `1` and the maximum is `1000`. Values such as `0` or `5000` fall outside that range. A tenant with more than 1000 groups needs several requests even at the largest page size.

**My parser expects an array and fails on the body.** The top level of the response is an object with three fields. The array of `BetaRBACGroup` objects sits under `data`. Beside it are the boolean `has_more` and the field `next_page`. Type `next_page` as nullable in your code, because it can be a string or null.

**Is the `anthropic-version` header required?** For this endpoint it is an optional string header. Anthropic's example request does send it, with the value `2026-10-21`:

```bash
-H 'anthropic-version: 2026-10-21'
```

Adding that line to a curl command makes the version header match the example.